Owen wants his plugin to state which Claude Code releases it is meant for. He wrote a plain word, "latest", in the manifest, and the validator says the value will be ignored.

The place for this is the `claude-code` value under `engines` in the plugin manifest. It must be a semver range, an expression covering a span of Claude Code versions. When Claude Code can't read the value that way, `claude plugin validate` prints:

```text
Must be a version range such as ">=2.1.0"; got "<value>". It will be ignored at load time.
```

Owen replaces the word with a range:

```json
{ "engines": { "claude-code": ">=2.1.0" } }
```

He picks the range that matches the versions his plugin targets and validates again. Left unfixed, the value is ignored when the plugin loads.